A student named Tomás wrote his first Python assistant that looks things up through functions. After running the function Claude asked for, he adds only the function's output to his history list, and he is unsure what else belongs there and in which order.

With the Claude Messages API, continuing a tool-use conversation takes two appends. Claude's whole reply goes in first as an assistant message, using `response.content` from the Anthropic Python SDK as is. The user message carrying the `tool_result` blocks (the tools' outputs) follows it.

```python
tool_calls = [block for block in response.content if block.type == "tool_use"]

MESSAGES.append({"role": "assistant", "content": response.content})
MESSAGES.append({
    "role": "user",
    "content": [
        {
            "type": "tool_result",
            "tool_use_id": tool_call.id,
            "content": process_tool_call(tool_call.name, tool_call.input),
        }
        for tool_call in tool_calls
    ],
})
```

Here `process_tool_call` is Tomás's own function that runs a tool by name. He then passes `MESSAGES` to `client.messages.create` again.